Why would execution time be billed for a request in which no code ran? Check whether the request included files. They are preloaded onto the container, so time is billed whether or not the tool gets called. This happens with the Claude API's code execution tool under time-based billing, which applies when the request lacks both web search at `web_search_20260209` or later and web fetch at `web_fetch_20260209` or later.